Writing "$2.3M" instead of "$2,347,892" makes a number easier to read, and "10x faster" resonates more than "900% improvement". Both examples come with two further instructions for handling data: set figures against benchmarks or previous periods, and highlight deltas and trends. Together they are the data presentation guidance that the executive-briefing skill in anthropics/claude-agent-sdk-demos gives Claude for briefings aimed at executives.